**Who trims matters: client or server**

Old tool output can be removed from the context in two ways with opposite results. If the harness shortens it in its own `messages` array, a Claude API model with preserved thinking, such as Claude Haiku 5.5, sees changed history, and later `thinking` blocks stop being valid. If the harness keeps sending the original and lets the API do the reduction, no edit has occurred. The features for that are server-side context editing, with tool-result clearing or thinking clearing, and server-side compaction.